A tool loop on the Messages API that handles async tools will sometimes receive a status sentence for the user followed by a tool call with no arguments. With `claude-opus-5-6`, or another model from Claude Opus 4.8 onward, that can look like the text block "The tests are running." and then:

```json
{ "type": "tool_use", "id": "toolu_02", "name": "wait", "input": {} }
```

This is a call to the wait tool, made when Claude has nothing else to do or say until a result arrives. It isn't the only possible response to a running result: Claude can also call other tools or end its turn.